An engineer on a freight-booking product has one Claude-powered step in mind for testing: pulling pickup dates out of customer emails. He already knows what he wants measured and would rather skip being asked from scratch. With the `claude-api` skill he can put that goal after the command:

```
/claude-api build-eval pickup date extraction from customer emails
```

`/claude-api build-eval` interviews the user in order to build an eval, a runnable test that feeds inputs to the app and grades the outputs. Its first question asks what the user wants to measure. Any argument passed with the command is treated as the answer to that first question, so Claude confirms "pickup date extraction" with him instead of asking openly. The rest of the interview still takes place, including the approvals of inputs and grading method.